**Which AWS region does a Claude CMEK key have to be in?**

No single region is mandatory. An AWS KMS key used as a customer-managed encryption key (CMEK) for Claude Platform or Claude Enterprise can be created in any AWS commercial region. If latency matters most, choose `us-east-2`, which gives the lowest.

You pick the region when you create the key. In the AWS KMS console, switch to it before clicking **Create key**. With the AWS CLI, pass it to `aws kms create-key` through the `--region` option, for example `--region us-east-2`.